# Conditions that attach to an organization, an account or a project on Amazon Bedrock

Some Claude models on Amazon Bedrock carry conditions beyond a valid model ID. The conditions apply at different levels, and knowing the level shows where to look.

**The organization: Claude Mythos.** Claude Mythos 5.2 (`anthropic.claude-mythos-5-2`, with the `global`, `us` and `eu` routing prefixes) and Claude Mythos 5.1 (`anthropic.claude-mythos-5-1`, with `global` and `us`) are limited-availability models. They are open only to organizations that Anthropic's verification programs have verified. The Cyber Verification Program is one such program.

**The customer, in AWS GovCloud (US): Claude Opus 5.6.** There the model comes only with zero data retention and only to customers eligible for Enterprise Frontier Safeguards. Eligibility is what counts, and the customer doesn't set up Enterprise Frontier Safeguards to gain this access. The AWS account team can say whether a particular account can use the model in GovCloud.

**The account, region by region: data retention.** Bedrock's data retention setting spans the AWS account in every region where it has been set. It isn't scoped to the model that prompted it. An administrator who enables retention in a region in order to use Claude Fable has also determined that Claude Opus 5.6 prompts and responses are retained there, unless Anthropic or AWS has confirmed the account for zero data retention with that model.

**The project: its own retention setting.** A project can carry a retention setting of its own, so a review of how Claude Opus 5.6 data is handled looks at projects as well as at the account's regional settings.